# Note to a new teammate: living with inference geo pins

Welcome aboard. You'll be maintaining our agents on Claude Managed Agents, which is in beta, and some of them set `inference_geo`. That field sits inside the agent's `model` object and fixes inference to `"us"` or `"global"`. We call such a setting a pin. Here is how pins behave on the Claude API; Amazon Bedrock handles some agent features differently.

Start with the agents that have no pin. They don't have a geo of their own. Every model request uses the workspace's default inference geo at the moment it is served, so a change to the default carries through to their later requests.

Pinned agents answer to the workspace's `allowed_inference_geos` list instead, and they answer to it repeatedly: when the pin is set, when a session is created from the agent, and on every turn. Having been approved once earns no exemption, since workspaces count on these checks for compliance and data residency. If someone edits the list so that it excludes a pin, that agent can't start sessions and its running sessions refuse further turns.

Agents that delegate have an extra rule. In a `multiagent` configuration, `subagents` and `workflows` each hold a `predefined_agents` list. The agent and everything in those lists need one identical pin, or all of them need to be unpinned.

Finally, you change or remove a pin by updating `model`. The object you send replaces the stored one whole, so `{"id": "claude-opus-5-6"}` with no `inference_geo` erases the pin. Repeat the field whenever you send `model` and want the pin to stay.